Linked organizations are the Claude Enterprise organizations held by a parent organization. An organization normally belongs to a parent, and a parent can hold several. Groups belong to that parent, and its linked organizations share them. On an Enterprise Admin API key, `read:rbac_groups` reads these shared groups and their members, while `write:rbac_groups` creates, renames, and deletes them and adds or removes members.